**A shortcut that can trigger a second search**

Two risks come with one tempting way to shorten search output in a Claude API application: the model may repeat the search, or its answer may lose facts it depended on. Both arise when a duplicate passage is replaced by a short reference to an earlier copy. Such a reference is called a pointer, and "already shown above" is the typical wording. Duplicates are better removed by listing the passage a single time with its query tags and citation label.